**Q: New developer starts Monday. Which Anthropic Terraform resource gets her into our workspace, and how do I take access away later?**

Use `anthropic_workspace_member`. In the Anthropic Terraform provider, it's the resource for people whose organization role is something like user or developer, which fits your new hire. When she leaves the project, destroying that resource removes her from the workspace.

Check her organization role first, though. Organization admins and billing members already hold a role in every workspace, so they need no membership resource. The API rejects attempts to add them to a workspace, and it rejects attempts to remove them from one as well. Leave people with those two roles out of your `anthropic_workspace_member` resources.